**Limiting cross-node data movement in Redshift**

Cross-node data movement is something to avoid in Amazon Redshift, and DS_BCAST and DS_DIST are the signs to watch for. Collocated joins call for well-designed distribution keys (DISTKEY), while columns that are often filtered call for sort keys (SORTKEY). `EXPLAIN` shows the query plan, `ANALYZE` and `VACUUM` should run regularly, and late-binding views give schema flexibility. To aggregate strings, Redshift uses `LISTAGG(column, ', ') WITHIN GROUP (ORDER BY column)`. Anthropic's Data Analyst plugin records all of this in its sql-queries skill, in the knowledge-work-plugins repository.